A science museum's on-call developer opens the log of a job that syncs service logins and finds three failed requests. All show status `400`, but only two have an error code beside them.

The job manages a Bundle's credentials through the Claude Tag API (beta, Claude Enterprise organizations only), and each line points to a different cause:

- `credential_limit_exceeded`: the job tried to add a credential to a Bundle that already holds 100.
- `credential_read_only`: the job tried to update or delete a credential that the API can only read. People change those in claude.ai.
- No error code: this is how the API answers when a field is outside its limit, for example a `display_name` over 255 characters.

For the blank line, the developer measures each field of the failed request against its limit and finds a 310-character name.